**Subagents in the Claude Agent SDK**

Subagents let a Claude Agent SDK agent delegate an isolated subtask to a fresh context. Research and review are typical examples of work suited to them. Setting them up takes two pieces together: the `agents` parameter, and an `allowedTools` list that contains `"Agent"`. In TypeScript, the second piece looks like this inside the `query()` options:

```typescript
allowedTools: ["Agent"]
```